**Q: Install steps for Anthropic's Small Business plugin? I use Claude Code, my partner uses Cowork.**

A: Your partner installs it in Cowork from claude.com/plugins. In Claude Code it takes two commands, run in this order:

```bash
claude plugin marketplace add anthropics/knowledge-work-plugins
claude plugin install small-business@knowledge-work-plugins
```

The first command adds the marketplace from the GitHub repository anthropics/knowledge-work-plugins, where Anthropic hosts the plugin. The second installs the plugin itself, identified as `small-business@knowledge-work-plugins`. Once it is installed, saying "get me started" begins the plugin's 15-minute setup.